Two hours into a database migration in Claude Code, Priya wants a helper to draft rollback notes. Her last helper knew nothing about the decisions she had already made, so she had to paste a long recap.

She needs a fork, a subagent that inherits the conversation so far. A fork starts with the full conversation history and the same system prompt and tools as the parent conversation. A non-fork subagent begins with a fresh context that holds the prompt passed to it, and it takes its system prompt and tools from its definition file, filtered for background runs.

Priya starts the fork herself:

```text
/subtask draft rollback notes for the migration so far
```

The fork runs in the background, and only its final result returns to her conversation. When agent view is turned off, `/subtask` isn't available and `/fork` starts the fork instead.